**Size of a 1920x1080 YUV420 (I420) frame**

A 1920x1080 frame in YUV420 (I420), the format the Zoom Windows Meeting SDK uses for raw video, occupies 3,110,400 bytes, which is 1920 * 1080 * 1.5. The Y plane, which holds brightness at full resolution, accounts for 2,073,600 bytes (1920 * 1080). The U and V planes hold color at half the width and half the height, 960 * 540, so each takes 518,400 bytes. The Zoom plugin's raw video capture guide uses this frame size as its worked example.